A fintech compliance analyst adds a state regulator to her watchlist, although her company's recorded jurisdictions include nowhere that this regulator covers. She has not noticed the mismatch.

The regulatory-legal plugin in Anthropic's claude-for-legal repository addresses this in its customize skill, which tells Claude to flag any change that would make the practice profile internally inconsistent. It names two examples. One is her case: a regulator in scope with no jurisdiction in the footprint that the regulator covers. The other is a "weekly digest" paired with a materiality threshold, the filter for which changes count, that yields fewer than one item a quarter.

The instruction is to flag the tension. When she makes the edit through `/regulatory-legal:customize`, Claude is to point out the conflict between the two settings.